Marcus, a recruiter, wanted a confirmation before Claude used the send tool on his email connector, so he set it to **Always ask**. In a Slack thread he allowed a task and found that Claude never used the tool and never prompted him about it.

In a Claude Tag channel thread, **Always ask** on a tool of a personal connector, meaning one on a member's own claude.ai account, depends on who set it:

- When the member set it, as Marcus did, Claude doesn't use the tool at all.
- When an Owner set it for the whole organization, Claude asks the member before each use, in a prompt only that member can see. This Owner setting was previously named **Needs approval**.

The per-use prompt Marcus wanted comes only from the Owner's organization-wide setting, so he needs to take the request to an Owner.